Comparing an Anthropic workspace's limit with its organization's limit is possible within a single Terraform result, because the organization-level figure for the same limiter type is included for reference. A `null` there means that the organization has configured no limit for that limiter type. The attribute is `org_limit`, found in each element of `items.limits` in the `anthropic_workspace_rate_limits` data source.